Docsworth is a plugin for Claude Code that appears in the Claude marketplace. Its listing describes it as "Team-owned, verified engineering knowledge for Claude Code." The listing names two parts of the plugin. One is an MCP server that cites only canonical pages inside their review SLA (service-level agreement), and the other is a set of skills for working on runbooks through pull requests.